**What's inside a Claude Cowork plugin, and why would a team want one?**

Out of the box, Claude Cowork is a generalist, and plugins are what turn it into a specialist for a given business function. Each plugin bundles three things: skills, subagents and connectors.

Skills are encoded workflows that tell Claude how a team does something. Subagents are autonomous workflows that Claude runs end to end without the user watching. Connectors are two-way integrations that let Claude read from and write to the systems the team already uses.